Some objects in a bucket you created and control will be impossible for your team to read under the Enterprise Frontier Safeguards beta. They hold prompts, responses, and model reasoning that Anthropic has encrypted in its own format, and they exist for automated safety monitoring. Owning the storage doesn't change who can read them. The name for this category is Sealed Safety Data.